"No chest pain" should not be recorded as chest pain being present, and "Mother had breast cancer" should not give the patient breast cancer. Likewise, "Watch for nausea" does not mean nausea is present, and "Started on lisinopril for hypertension" does not mean lisinopril caused the hypertension. Rule 6 (classify assertion) of Anthropic's clinical-note-extract skill exists to prevent these extraction errors, which the skill's `failure-modes.md` groups as failure mode 5 under the name assertion flattening.